Config precedence in the Claude Office add-in has three levels. Manifest params sit at the bottom. Per-user extension attributes, which are values written on a user's Azure AD account, override the manifest. A response from a bootstrap endpoint, a service the organization hosts to supply dynamic config, overrides both of the others. Each extension attribute value can be at most 256 characters long.